Deciding whether a tool call may go ahead, before it executes, is the job of permission policies in self-hosted Claude Managed Agents. Making sure that credentials don't land in an agent's sandbox or prompt falls to credential vaults. Narrowing the set of hosts reachable from sandboxes is done by the egress gateway. All three can be combined with the session reviews that report risky agent behavior, known as risk detection.